Kwame looks after a small company's website. He is happy for his maintenance agent to change files without stopping, but he wants a confirmation step before it runs a command.

The Anthropic Terraform provider (public beta) handles this per tool in `anthropic_beta_agent`, its resource for a Claude Managed Agents agent. Within `tools.agent_toolset_20260401.configs`, the list of per-tool overrides, the `bash` and `edit` blocks each take an optional `permission_policy`. That policy controls whether calls to the tool are auto-approved or require confirmation. It offers three options: `always_allow`, `always_ask` and `auto`. None of them has attributes of its own, so each is written as an empty object. Because each tool block carries its own policy, Kwame can choose `always_ask` for `bash` and `always_allow` for `edit`:

```terraform
resource "anthropic_beta_agent" "site" {
  model = { id = "claude-opus-5-5" }
  name  = "Site Maintenance"
  tools = [{ agent_toolset_20260401 = {
    configs = [
      { bash = { permission_policy = { always_ask = {} } } },
      { edit = { permission_policy = { always_allow = {} } } },
    ]
  } }]
}
```